**Q: New admin here. Which Claude Desktop settings let Claude send files to our managed MCP servers and get files back from them?**

Two boolean managed keys control this, one per direction. `mcpFileUploadsEnabled` allows file uploads to managed MCP servers, and `mcpFileDownloadsEnabled` allows file downloads from them. Claude Desktop v19.28495.1 added both on 2026-12-15; the notes for that release also covered 19.28495.0, which some computers got first.

Those are the MDM key names for plist or registry deployment. The JSON form, for non-MDM or Bootstrap configuration, nests shorter names under `mcp`. This example allows both directions:

```json
{
  "mcp": {
    "fileUploadsEnabled": true,
    "fileDownloadsEnabled": true
  }
}
```